**`otlpContentCapture`**

`otlpContentCapture` is the configuration key that adds content to the OpenTelemetry export of Claude Desktop on third-party (3P). By default the export includes session metadata but not message content. The key takes an array of categories chosen from `userPrompts`, `assistantResponses`, `toolDetails`, `toolContent` and `rawApiBodies`, for example:

```json
["userPrompts", "toolDetails"]
```

Captured content is exported only to your configured `otlpEndpoint`, the address of your collector. Anthropic does not receive it.